A QA engineer is writing test cases for a TypeScript app that connects to tools over the Model Context Protocol (MCP). Some login servers return a value naming themselves and others don't, and she needs to know which responses should fail.

That value is `iss`, the issuer parameter of SEP-2468, a Final MCP proposal created 2026-03-25. Its reference implementations in the MCP Go SDK and TypeScript SDK behave alike: they note the expected issuer before redirecting and compare any `iss` that arrives. Her cases follow from that:

- `iss` present and matching: it passes, whether or not the server advertises support.
- `iss` present and different: the response is rejected.
- `iss` absent while the server advertises `authorization_response_iss_parameter_supported: true`: rejected.
- `iss` absent and support not advertised: not rejected for the absence.

Requirements may have moved since finalization, so the current MCP specification decides any conflict.